**Q: I've run support teams for years, and my worry is lazy lookups. Presumably Claude takes the first hit it finds when running `/customer-research`?**

The instructions say otherwise. The customer-research skill in Anthropic's customer-support plugin tells Claude: "Don't stop at the first result — cross-reference across sources." Claude is to search systematically through five tiers, meaning ranked groups of places to look, and to adapt the search to whichever tools are connected. The tiers are:

1. Official internal sources
2. Organizational context
3. Team communications
4. External sources
5. Inferred or analogical sources

Tier 1 carries the highest confidence, and Tier 5 is for cases in which direct sources don't yield answers.